A paralegal at a defense firm has been asked to find out what kind of court records Claude could reach if the firm connected it to a legal data provider. The firm's cases are in state courts, so that coverage is what matters to him. The Claude marketplace listing for the Trellis plugin answers the question. According to that listing, Trellis gives Claude direct access to "the largest state trial court dataset in the U.S." The listing names four kinds of records in the dataset: dockets, rulings, verdicts and filings. When he reports back to the partners, he notes that the claim about size is the listing's own, and that the data described is from state trial courts in the United States.